Some steps in a Claude API agent loop generate large tool results of which the main loop needs only a one-line outcome. Running such a self-contained step in a nested loop, possibly on a cheaper model, keeps the bulk out of the parent's context. The nested loop begins with its own prefix and cannot reuse the parent's prompt cache, and the approach is a poor fit if the model making the decision depends on the intermediate details. This nested loop is called a subagent.